**Decision guide: does BlueConic MCP fit the job?**

BlueConic MCP is the software behind the BlueConic plugin in the Claude marketplace. MCP refers to the Model Context Protocol, which supplies callable tools to a client application. Four questions, answered from what the BlueConic listing says, show whether it suits a task.

*Is the goal to look into data held in BlueConic?* That is the plugin's stated use. It links Claude with a user's BlueConic CDP (customer data platform) so that the data in the user's tenant can be explored, and the MCP tools for doing so are generated dynamically.

*Does the task only need to read?* The endpoints that BlueConic MCP turns into tools are BlueConic's GET endpoints, which are read-only. A task that consists of retrieving and examining tenant data matches that scope.

*Where does it run, and what does it load?* BlueConic MCP is run locally. At startup it loads the tenant's OpenAPI specification, the machine-readable document that describes an API's endpoints.

*Does the team work in tools besides Claude?* One codebase covers several clients. The listing names Cursor and VS Code as working with the same code that serves Claude, and it extends the claim to other MCP clients that are stdio-based, that is, clients that talk to the server through standard input and output. A team in which one person uses Claude and another uses VS Code can therefore rely on the same BlueConic MCP codebase.